**Opening an already connected MCP Inspector from a script or CI**

One navigation is enough for a driver (a script, a CI harness, or the Inspector CLI's `--print-handoff`) to land in the MCP Inspector web client with a server connected. The driver supplies an `http:` or `https:` server address, since `javascript:` and `file:` values are turned away. It chooses `sse` or leaves the transport at `http`, and it must pass the session token generated for that launch as protection against CSRF. These go in the deep link parameters `serverUrl`, `transport` and `autoConnect`:

```
http://127.0.0.1:6274/?serverUrl=<url>&transport=http|sse&autoConnect=<token>
```